After a timeout, network error, or 5xx status in the middle of paging, a Compliance API client has not lost its place, because failed requests do not advance the position. Recovery consists of repeating the identical call with the unchanged paging value. A new value should be adopted only after the page behind it has been saved. This works because Anthropic keeps cursors and page tokens from successful pages valid for reuse, apart from time limits on the local session endpoints during long pauses.